Giving breach notification, submitting a data protection impact assessment (DPIA) to a regulator, signing a data processing agreement (DPA) and sending a data subject access request (DSAR) response all carry legal consequences, so a non-lawyer using the privacy-legal plugin meets a pause before each one. The pause includes a question about whether an attorney has reviewed the matter and a short brief meant to make the talk with that attorney quick. Claude describes this arrangement during setup, following the `cold-start-interview` skill in Anthropic's claude-for-legal GitHub repository.